**A removed tool wakes a blocked thread**

Removing the tool of a waiting call through an update can set an idle thread in motion although other calls remain unanswered. A single answer can do the same, and so can an accepted message or one from inside the session. The thread may then return to idle without the agent responding at all. These are the early exits from `requires_action` in Claude Managed Agents with async tools (beta). Without them, the thread becomes `running` upon your answer to the final waiting call.